A university's platform administrator keeps a checklist taped to his monitor: whenever a colleague adds a new outside service to Claude, revisit the research staff's role and set its permission level by hand. On a Claude Enterprise plan, the All connectors row makes that checklist unnecessary.

The row sits at the top of a custom role's Connectors tab, under Organization settings > Roles, above the list of connectors (the outside services) that the organization has added. It sets a baseline permission level for every connector at once, and that baseline also covers any connector added later. He sets All connectors to "Needs approval" as the role's default, so members confirm each call. Then he overrides individual rows, raising one trusted connector to "Always allow" and lowering another to "Blocked." A connector added next term starts at "Needs approval" for that role with no further edit.